**`helm install mcp-tunnel`: installing MCP Tunnels on Kubernetes**

The `helm install` command below deploys MCP Tunnels, Anthropic's private beta feature that connects Claude to MCP servers inside a private network. It installs chart version 0.1.0 into a dedicated `mcp-tunnel` namespace, using a `values.yaml` that already contains at least one route. Load the Tunnels API token into an environment variable first; `read -rs` hides what you paste.

```shell
read -rs API_TOKEN && export API_TOKEN

helm install mcp-tunnel \
oci://us-docker.pkg.dev/anthropic-public-registry/charts/mcp-tunnel \
--version 0.1.0 \
--namespace mcp-tunnel --create-namespace \
-f values.yaml \
--set api.token="$API_TOKEN"
```

As soon as the install completes, revoke the API token.